On a whiteboard, the IT lead of a solar installer has listed what she wants to automate about Claude in Slack: switch it on only where a manager has signed off, track configuration in Git, and link a newly acquired company's Slack workspace.

The first two items match the Claude Tag API, a beta API for Claude Enterprise organizations that configures Claude Tag (Claude as a teammate in Slack). It fits when you want to:

- turn Claude on only in approved channels
- keep configuration in version control
- manage Claude Tag with Terraform
- audit Claude Tag settings
- have a script give a channel its tools

The third item doesn't fit. Some tasks stay in claude.ai, and connecting a Slack workspace is one of them, so a person handles that step there.